**My unit tests mock MCP responses with Claude's text as the first block. Is that realistic?**

Not under `mcp-client-2026-09-15` or `mcp-client-2026-11-21`, the MCP connector beta headers that support pinned tool lists. When the Claude API asks a remote MCP server for its tools while producing a response, that response opens with an `mcp_tool_listing` block, a record of the tools returned. You get one such block per server asked, so a request that queries two servers begins with two.

Servers the API didn't ask, for example one with a pinned toolset, produce no listing. Mock both cases, and make the code under test select blocks by `type` instead of reading `content[0]`. In Python:

```python
listings = [b for b in response.content if b.type == "mcp_tool_listing"]
```